Noor maintains a typed client for her agency's tooling. After changing a Slack channel's Claude Tag configuration, she wants to show the administrator the result, so she needs to know what kind of object comes back and what its settings represent.

The Update Slack Channel endpoint of the Claude API (beta, `POST /v1/organizations/claude_tag/slack_channels/{id}`) returns a `BetaClaudeTagSlackChannel` object. It represents a Slack channel set up for Claude Tag, and its settings can mean one of two things. They are the settings that the channel stores or, with `include_inherited`, the settings that apply in it.

The difference matters because a channel can inherit a setting: sending a setting as null clears the stored value, and the channel then inherits it. Noor's screen should label stored values as stored, not present them as everything that applies in the channel.